google-docs-client-report is one of 12 skills in the Claude marketplace plugin Google Docs Skills - Automations.app, which is made by Automations.app. Its listed job is to build concise performance reports in Google Docs. The skill works from supplied material: the description says that the reports are built from metrics and evidence that have been supplied to it.